# Worked example: loading an unlisted refunds skill over MCP

Suppose an MCP server implements SEP-2640 (Skills Extension, created 2026-04-23) and has a catalog of Agent Skills too large to enumerate fully. One skill, `skill://acme/billing/refunds/SKILL.md`, is missing from its `skills/list` result.

**The pointer.** The server mentions that URI in its `instructions` field, which SEP-2640 permits but does not require. The host needs no discovery logic to support this. The URI lands in the model's context as text, and it can be fetched with `resources/read`.

**The entry.** To verify the skill, the host asks for its metadata and digests:

```json
{
  "jsonrpc": "2.0",
  "id": 5,
  "method": "skills/get",
  "params": { "uri": "skill://acme/billing/refunds/SKILL.md" }
}
```

The server MUST answer even though the skill was never listed, because the obligation covers everything it serves. The bare URI was already enough to read the file, and the entry now lets the host verify the content and bind an approval to it.

**The load.** Fetching uses ordinary `resources/read`, which has no special behavior for skills and does not activate anything. Activation happens in the host's own skill-loading path. There the host checks the content against the entry, obtains any user approval that is required, and opens the window in which it is acting on the skill, a period that starts when `SKILL.md` enters the model's context.

**The supporting file.** The instructions link to `references/GUIDE.md`. Such links are relative paths, resolved against the skill's root, which is the directory holding `SKILL.md`. The client therefore reads `skill://acme/billing/refunds/references/GUIDE.md`. It does not start from the root of the `skill://` scheme.